# Getting a script to vet deletions in Claude Code

To have a project script look at `rm` commands before Claude Code runs them on macOS or Linux, three nested pieces are needed: an event that fires ahead of the tool call, a filter for the Bash tool, and a handler that launches the script only for subcommands matching `rm *`. Those pieces combine into one JSON entry:

```json
{"hooks": {"PreToolUse": [{"matcher": "Bash", "hooks": [{"type": "command", "if": "Bash(rm *)", "command": "${CLAUDE_PROJECT_DIR}/.claude/hooks/block-rm.sh", "args": []}]}]}}
```

The result is a `PreToolUse` command hook pointing at `.claude/hooks/block-rm.sh`.